A 400 error after changing effort mid-conversation on Claude Sonnet 5.5 is expected when `between_tools`, the setting for running without up-front thinking, is active. Varying the level by turn needs adaptive thinking. Under adaptive thinking, a conversation can move from one level to another with its prompt cache preserved, which a change to the top-level `effort` value would invalidate. The new level stays in force until a further change overrides it. This mechanism is per-message effort, currently in beta.